Dmitri builds an agent that fills in warehouse inventory forms on a remote desktop. He wants a cache marker on the desktop tool definition in his requests, but he never writes that definition by hand. He passes an object to the tool runner, so he sees no JSON to edit.

He is using the beta computer toolset of the Anthropic TypeScript SDK, `computer_toolset_20260801`, through a subclass of `BetaAbstractComputerToolset20260801`. The whole family of desktop tools is a single `tools[]` entry, and the `toolConfigs` option sets `cache_control` on that entry:

```ts
const desktop = new MyDesktop(backend, {
  confirm,
  toolConfigs: { cache_control: { type: 'ephemeral' } },
});
```

`MyDesktop` is his subclass, `backend` is whatever reaches the desktop, and `confirm` is his approval callback. `toolConfigs` should not be confused with `configs`, the separate option that turns a single tool such as `zoom` off.